**Q: I assume setting `max_items = 0` on `anthropic_federation_rules` gives me an empty list. Right? And what else can I pass it?**

No, it does the opposite. In the Anthropic Terraform provider, `max_items` is a Number that sets the maximum number of items to fetch, and when it is unset or 0, all items are fetched.

The `anthropic_federation_rules` data source takes three arguments, all optional. Besides `max_items`, there is `include_archived`, a Boolean that includes archived resources and defaults to false. The third is `issuer_id`, a String that filters the results to rules referencing that federation issuer.

```hcl
data "anthropic_federation_rules" "sample" {
  include_archived = true
  max_items        = 10
}
```

This block fetches at most 10 rules and includes archived ones.